Before each term, a school-timetabling agent on the Claude API checks room availability for eighty classes. It makes one tool call, returns to the model, makes the next, and so on, although nothing has to be decided between the checks.

Programmatic tool calling fits this pattern. When a run of tool calls needs no reasoning in between, the feature lets Claude write one script that makes all of them. The model is not sampled again until the script has finished, so the repeated trips through the model disappear.

Two kinds of job gain little. The feature carries a fixed overhead, so a few small calls, such as checking three rooms, hardly benefit. The same holds for a chain in which each call depends on reading the last result, for example resolving a clash by trying one room and choosing the next from what came back.